**Decision guide: is Tenable Hexa AI a fit?**

Each question below pairs a team's situation with what the Claude Marketplace listing for Tenable Hexa AI says about the product.

**Does exposure management stop when the team logs off?** Hexa AI lets users set autonomous routines that execute critical exposure management tasks while the team is offline. The listing describes the broader goal as an always-on defense, delivered by an autonomous fleet of AI agents that Hexa AI orchestrates, with operational ROI (return on investment) as a second stated aim.

**Is the team unsure which scan findings can actually be combined into an attack?** Hexa AI uses Claude Mythos for adversarial reasoning over vulnerability scan data. The output is a set of vulnerability chains viable in the customer's environment, and each one arrives with evidence and a fix to break it.

**Is the team struggling to keep pace with attackers?** The listing positions Hexa AI for coordinating complex workflows at machine speed, removing manual drudgery, and scaling operations before attackers exploit security gaps. It summarizes the product as automating complex security workflows and converting exposure intelligence into continuous action.

**Can the budget support the entry level?** Purchases start at 10M tokens a month and grow in packs of 1M tokens.

**Does the organization hold an Anthropic commitment?** Hexa AI is sold through Claude Marketplace, and an organization that is eligible may direct a portion of that commitment toward buying it.